**Claude Code artifacts and the artifact gallery**

Claude Code artifacts are live, interactive web pages that a session publishes to a private URL on claude.ai. They appear in the same gallery as the artifacts created in claude.ai conversations. An artifact published from a Claude Code session is therefore found alongside the ones you made while chatting on claude.ai.